Elena's developer-onboarding server sometimes cannot finish an operation because it lacks the user's GitHub username. Today it fails and tells the person to start over.

Model Context Protocol (MCP) version 2026-07-28 offers another route. A server MAY answer `tools/call`, the request that invokes a tool, with an `InputRequiredResult` when it needs more input before completing the call. This follows the multi round-trip requests mechanism:

```json
{
  "jsonrpc": "2.0",
  "id": 2,
  "result": {
    "resultType": "input_required",
    "inputRequests": {
      "github_login": {
        "method": "elicitation/create",
        "params": {
          "mode": "form",
          "message": "Please provide your GitHub username",
          "requestedSchema": {
            "type": "object",
            "properties": { "name": { "type": "string" } },
            "required": ["name"]
          }
        }
      }
    },
    "requestState": "eyJsb2NhdGlvbiI6Ik5ldyBZb3JrIn0..."
  }
}
```

The `inputRequests` object is keyed by name, here `github_login`, and `requestState` is a string that the client sends back when it retries with the answer.